Some questions about young consumers fall outside the data that Cafeteria makes available. A user who hits such a gap in Claude can be shown an offer for a custom research table, and can then choose to have that request sent to the Cafeteria team. Without the user asking, no request is sent. This two-step handling of uncovered questions is part of the Cafeteria connector for Claude.